**Is one storage setting enough to receive Safety Case files?**

*I picked a bucket under Safety Case and Transcript storage in the Claude Console, so I think we're done with Enterprise Frontier Safeguards storage. A coworker says there's another setting. Who's right?*

Your coworker is. In the Enterprise Frontier Safeguards beta, Safety Case files are delivered only for a workspace that has a safety data bucket. You select that bucket under **Sealed Safety Data storage**, which is separate from **Safety Case and Transcript storage**.

The two settings serve different purposes. The one you completed selects the Case bucket, where readable Safety Cases and Transcripts go. The safety data bucket holds Sealed Safety Data, which your team can't read, but file delivery for the workspace depends on it.